Python code that targets Claude Platform on AWS starts with the `aws` extra of the Anthropic Python SDK. The workspace can be identified through the environment, with `ANTHROPIC_AWS_WORKSPACE_ID`, or in code, with the `workspace_id` constructor argument. The class that takes this setting is `AnthropicAWS`, a beta client imported from the `anthropic` package.

```bash
pip install "anthropic[aws]"
```

```python
from anthropic import AnthropicAWS
```